# Organization-level control of the MCP connector

The MCP connector is a beta feature of Claude Platform. A developer adds `mcp_servers` to a request, and Claude can then call tools on remote Model Context Protocol (MCP) servers with no separate client. The parameter works in the Messages API and also in the Message Batches API, where MCP tool calls carry the same pricing as in regular Messages API requests.

One switch governs the feature for a whole organization. It is labeled **Allow access to the MCP connector** and appears on the **Capabilities** page of the Claude Console. An organization admin can turn it off. Its default state is on, and the effect of changing it isn't necessarily immediate: up to an hour can pass before the change applies.

Three products respond to the off state, each in its own way. A direct Messages API call containing `mcp_servers` is rejected with the error code `organization_mcp_servers_disabled`. In a message batch the outcome is recorded per request, and each one that includes `mcp_servers` receives an `errored` result. In Claude Managed Agents, where MCP servers are declared on the agent, sessions lose the ability to use those servers.

The switch reaches fewer platforms than the connector does. The connector is in beta on four: the Claude API, Claude Platform on AWS, Claude Models on Google Cloud (Anthropic managed), and Microsoft Foundry. Only the first three offer the organization setting, which means an admin won't find this control for Microsoft Foundry.